A member asks a running club's coaching app, "Given my recent times, which upcoming local race suits me?" The reply from `claude-opus-5-6` requests the member's training log and also contains a web query, but no search results. The developer suspects the search broke.

This is expected on the Messages API. The training log is a client tool, one that the app's own code executes, while the API runs the web search tool. When Claude calls both in the same group of parallel tool calls, the API returns `stop_reason: "tool_use"` rather than `pause_turn`, and it holds off on the search.

The app should run its log lookup and send back the client tool results as `tool_result` blocks. The API then performs the pending search in that next request. A request whose last message has only `tool_result` blocks continues the same turn.